**Q: I work at a biotech company. I figured the Open Targets data in Claude is limited to academic use. Is that right?**

That is mistaken. The Open Targets Platform data you reach through Claude's Open Targets connector is available for commercial use as well as academic use. The Platform is marked CC0 1.0, a dedication that places the data in the public domain, so downstream users may consume it without restriction. The Open Targets Platform licensing documentation has further details.

The connector's code carries a different license from the data. The code of the Open Targets connector is licensed under Apache 2.0, while CC0 1.0 is the mark on the Platform data.